**Working across several repositories in one Claude Managed Agents session**

A session in Claude Managed Agents runs an agent inside a sandbox, and the `resources` array passed at session creation decides what gets mounted there. When a task spans more than one codebase, the array holds one `github_repository` entry for each repository. The C# and Go SDKs capitalize the field as `Resources`. Every entry has its own `url`, `mount_path` and `authorization_token`, so each clone lands in a separate directory.

In the Python SDK, a frontend and a backend are described like this:

```python
resources = [
    {
        "type": "github_repository",
        "url": "https://github.com/org/frontend",
        "mount_path": "/workspace/frontend",
        "authorization_token": "ghp_your_github_token",
    },
    {
        "type": "github_repository",
        "url": "https://github.com/org/backend",
        "mount_path": "/workspace/backend",
        "authorization_token": "ghp_your_github_token",
    },
]
```

The list deserves some planning, because the set of repositories is fixed once the session exists. A mounted repository stays attached for as long as the session lives, and a different set of repositories calls for a new session.

Credentials are more flexible. On a running session, a developer can list the repository resources and rotate their authorization tokens. Updates address a resource by its `id` (`ID` in C# and Go), a value shaped like `sesrsc_01ABC...`. That identifier comes back when the session is created, and it can be fetched later with `GET /v1/sessions/{session_id}/resources`.

GitHub access is a beta feature on every model. It is offered on the Claude API, Claude Platform on AWS, and Claude Models on Google Cloud (Anthropic managed).